**`result.type: "stopped"` from an accepted archive**

`result.type: "stopped"` is the result given to each dynamic workflow run that is still open when the server accepts an archive of a Claude Managed Agents session (beta). You won't see that result on the session's stream. After the archive, the run's `workflow_run.status_ended` isn't streamed, and neither is the `phase_ended` of any phase (a stage of the workflow) that was still open. List the session's events to read them. An accepted delete differs: no `workflow_run` event reports that the session's runs ended.